"How does it know what product we're studying?" asks a medical writer who has just taken over a colleague's half-finished study plan for an asthma treatment.

In the Clinical Trial Protocol skill, a Claude Code skill in Anthropic's anthropics/healthcare repository, the answer is a file. The research step begins by reading `waypoints/intervention_metadata.json`. The skill tells Claude to take these items from it: the intervention name, the type (device, drug or biologics), the description, the indication, the target population, the initial context and the discovery clarifications.

The type decides which regulatory research follows. Device-specific research runs only when `intervention_type` is "device", and drug or biologics research runs only when it is "drug" or "biologics". To see what the research will be based on, the writer opens that file.